Sam is writing the "should stay out" half of a test set for his CSV analysis skill. So far he has "Write a fibonacci function" and "What's the weather today?", and he wonders whether those are good enough.

Both are weak negatives for Agent Skills trigger testing. The first is plainly irrelevant and tests nothing, and the second has no keyword overlap, which makes it too easy. Strong negatives are near-misses, which share words or concepts with the skill but need different work. "I need to update the formulas in my Excel budget spreadsheet" overlaps on spreadsheet and data concepts, yet the job is Excel editing. "can you write a python script that reads a csv and uploads each row to our postgres database" involves CSV, but the task is database ETL and involves no analysis. Sam should swap in prompts like these two.